The software architect at a regional grocery chain cannot look at every change, yet she wants a say on the dangerous ones before an AI agent writes any code. Anthropic's AI-native SDLC playbook says that Claude Code plan mode, where Claude reads the codebase and drafts a plan, moves design review to before any code is generated, when changing course is still a matter of editing a document.

The ordering does not rely on discipline. Plan mode enforces it, since Claude cannot edit files until the engineer accepts the plan. The plan and its revisions are logged along with who accepted it.

Approval is split by risk. The engineer approves routine changes, and anything the organization classes as higher risk goes to a tech lead or architect. Her review time goes to that second group.